Access Transparency switches on for good in a workspace, new or existing, after any one of four actions by a company that offers Enterprise Frontier Safeguards (EFS) to customers: enabling EFS, disabling Anthropic Human Review, attaching a bucket, or attaching a customer-managed key. The feature is the Compliance API record of Anthropic personnel accessing your data. Registering a bucket without attaching it leaves Access Transparency off. While Human Review is on, Anthropic can refuse the bucket or key attachment. These triggers apply on Claude Platform, Claude Platform on AWS, and Claude Models on Google Cloud (Anthropic managed).